"Chief of Staff as a Service" is monday.com's label for its executive office agent team, which has three AI agents according to an August 2026 claude.com article. The Operator Agent books meetings, preps briefings, converts decisions into tracked tasks, and monitors priorities. The Org Health Agent scans for revenue risks, cost leaks, and failing initiatives. The Strategy Consultant Agent identifies growth opportunities and generates action plans.